**Briefing: simulation testing in the Vapi MCP connector**

*Context.* According to the Vapi MCP listing in the Claude marketplace, Vapi is a platform on which people build voice AI agents, and those agents both make phone calls and answer them. Vapi MCP is the connector through which Claude works with them.

*The capability.* The listing calls it "Test before going live." It has three parts: Claude creates simulations, runs them against the user's agent, and reviews the results.

*The tools.* Eleven of the tools named on the listing have "simulation" in their names. Sorted by the object each name refers to, they form five groups.

- The simulation itself appears in `create_simulation` and `list_simulations`.
- Personalities appear in `create_simulation_personality` and `list_simulation_personalities`.
- Scenarios appear in `create_simulation_scenario` and `list_simulation_scenarios`.
- Suites appear in `create_simulation_suite` and `list_simulation_suites`.
- Runs appear in `list_simulation_runs`, `get_simulation_run` and `get_simulation_run_item`.

Among these eleven, simulations, personalities, scenarios and suites each have one create tool and one list tool. The two get tools both concern runs: one names a run and the other names a run item.

*What else Claude can change.* A user who reviews simulation results and wants a different agent can stay in the same connector. Vapi MCP lets Claude edit the tools that an agent relies on during calls, as well as create them. Booking, lookups and call transfers are the listing's examples of such tools, and `create_tool` and `get_tool` are among the connector tools for that work.